**Permission prompts in self-hosted sessions**

A permission prompt is Claude Code's request for approval before a tool call. In a self-hosted environment, which runs cloud sessions on your own infrastructure and is in public beta on Team and Enterprise plans, the session has no terminal attached. A tool call that nothing pre-approves therefore prompts through the session UI. If nobody answers, the turn stalls until the user responds in that UI.